`usage` is the value to track when application code resumes every pause with Resumable Messages, a beta feature of the Claude API. Add it up across the requests of the turn, and stop resuming once the total reaches a limit that the application has chosen for that turn. The running total is needed because `max_tokens`, `server_timeout_minutes` and a server tool's `max_uses` bound only a single request.